The founder of a small manufacturing company in Shizuoka has been treating the 10% tax on the firm's Claude invoices as money that is simply gone. A friend who runs another company tells him that he may be able to recover it, and he wants to know how.

The route is the qualified invoice that Anthropic issues. Since April 1, 2026, Anthropic adds Japan's consumption tax (JCT) to its services for Japanese customers. A corporate customer can receive input tax credits by using Anthropic's qualified invoices, on the condition that the corporation is subject to consumption tax. The founder should take those invoices to his company's tax representative, who is the contact for the details of the credit. This option is for corporate customers and does not extend to individuals.